For a greenhouse-sensor dashboard, Greta planned to write a script that downloads each Claude API resource and compares it with the repository, to catch anyone editing it behind the files' back.

`ant apply` (CLI 1.30.0 or later) already detects such changes, using what it recorded in its lockfile, `claude-lock.json`. The check depends on where the change happened and on the resource kind:

| Change | What is compared |
|---|---|
| An agent or skill edited outside the files | The recorded version against the current version |
| Any other resource edited outside the files | The `updated_at` timestamp saved in `stamp` |
| A file edited in the repository | `hash`, a fingerprint of what was last sent |

So Greta's agent is tracked by version, while her environment and memory store are tracked by timestamp. Her own edits to the files are caught through `hash` on the next run.